**Replacing a hand-supplied token for agent tools**

Every few weeks, a developer at a museum ticketing company fetches an access token by hand and gives it to the agents that call the exhibit-booking tools. Those tools sit on an MCP server protected by an authorization server, and the agents run on self-hosted Claude Managed Agents.

Workload authorization grants (WAG) address this chore. They belong to agent identity in self-hosted Claude Managed Agents and are in beta. With grants set up, the self-hosted server can get an OAuth access token for each agent, in place of a token that the developer supplies. The agents can then call MCP servers that an authorization server protects. Setup has two sides: the server's operator configures grants once for each MCP server, and the agent's developer gives access to each agent that calls that MCP server.